Getting a TypeScript type out of a Zod schema takes one line per type in Canopy, the JIRA-like app specified for the AWS re:Invent 2025 long-horizon coding agent demo. After two imports, each exported type wraps `typeof` a schema in `z.infer`:

```typescript
import { z } from 'zod';
import * as schemas from './schemas';

export type Issue = z.infer<typeof schemas.IssueSchema>;
export type CreateProject = z.infer<typeof schemas.CreateProjectSchema>;
```

The file that collects these declarations is `shared/src/types.ts`, and its contents are laid out in the Canopy build plan in the archived anthropics/riv2025-long-horizon-coding-agent-demo repository.